Lena, a freelance web developer, keeps leaving the house and then realizing she forgot to make her terminal session reachable from her phone. Her fix so far is a sticky note on the monitor.

Claude Code can do this for her. Remote Control connects a local session to claude.ai/code and the Claude mobile app, and it has an auto-connect option covering every interactive session. She runs `/config` inside Claude Code and finds **Enable Remote Control for all sessions**, which accepts three values: `on` connects automatically whenever an interactive session starts, `off` disables auto-connect in her user settings, and `default` clears her choice. Lena picks `on`.

Auto-connect settings exist elsewhere too. In the VS Code extension, the command menu's Settings section holds **Enable Remote Control for all sessions**, and the Desktop app has its own auto-connect setting.